A reviewer named Tomasz opens a pull request (PR) in anthropics/anthropic-sdk-python, the repository of the Anthropic SDK for Python. The description mentions one new option, but the diff adds two. It also alters how the code behaves when the new feature is turned off. He wonders whether these are worth raising when nothing is visibly broken.

The repository's `REVIEW.md` says to report both as Important, as it does functional bugs. One item covers "A new public name, parameter or option that the PR description does not list", which catches the second option. Another covers "A behavior change that still applies with the PR's feature switched off".

Tomasz should also compare the diff with the repository's `CLAUDE.md`. A violation of that file is likewise reported as Important, and his comment has to quote the rule that was broken.